An engineering director is wiring up an incident assistant for one of his teams. The company runs dozens of tools, and he wants to know the smallest set he has to connect and what level of permission to grant.

For Anthropic's On-Call Kit, he attaches connections to the access bundle of Claude Tag (@Claude in Slack). The bundle is Claude Tag's identity with its own service-account credentials, and only a Claude org Owner can attach connections to it. The kit's TAG-SETUP.md sets the minimum at three: the metrics source, the log store and the code host. The code host connection must include the kit's repo, so that Claude can read its playbooks. The pager is an optional fourth.

As for permissions, the guide says to use read-only credentials everywhere to start.